**Change the model or trim the settings?**

A retry on a second Claude model can miss its fallback credit (beta) because of that model, and the fix depends on which of two problems occurred. If the refusal doesn't permit the model as a fallback, switch to a permitted model; the outcome's `reason` for this is `invalid_target_model`. If the model rejects certain settings, keep it and delete the fields that `remove_to_redeem` lists; this case is `variant_fields_present`. The credit token lives 5 minutes from the refusal, so the corrected request has to go out inside that window.